`/ship` and `/steward` can be off in the Desktop app when it uses a third-party provider. In Claude Code, `/ship` opens a pull request and has Claude keep working on it, and `/steward` starts that ongoing work, called a watch, on a pull request that is already open. With this combination of app and provider, run the two commands from the Claude Code CLI.